**How the Compliance API knows which chat file to download**

To say which file should be downloaded, a request to the Claude Compliance API's "Download file content" endpoint puts the file's tagged ID directly in the URL, between `files/` and `/content`. A tagged ID looks like `claude_file_abc123` and is passed as a string. No other value goes into the path. In the route template, `GET /v1/compliance/apps/chats/files/{claude_file_id}/content`, this slot is the parameter named `claude_file_id`.